The maker of a marketing copy generator is writing help text for customers who want its Claude usage charged to their own Claude organization. Two questions keep arriving from pilot users: who at the company is allowed to say yes, and can they limit how much the app spends?

With Linked billing, in beta on the Claude API, the approval happens on Claude's approval page after someone clicks the "Link your Claude organization" button in the product. The person approving must hold the Admin or Billing role in the customer's Claude organization, so a copywriter without either role should pass the task to a colleague who has one. That approver can also set a monthly spend cap for the app. Once the customer reaches the cap, the Claude API refuses requests billed to that customer.